**Q: Did switching Claude models change Juno's conversion numbers?**

Yes, for the first conversation. Juno, an AI health assistant for people with chronic illness, reported that moving a new user's first conversation from Claude Sonnet to Claude Opus lifted conversion by 3 to 4%. The reason given in Anthropic's case study on Juno is that new users reached a moment of value sooner. The gain concerns that opening conversation specifically. Juno still runs on a mix of models: Claude Sonnet carries the everyday check-ins, Claude Opus takes the tool calls where accuracy matters most, and Claude Haiku reads transcripts to extract symptoms and score their severity.